Hebbia's "Research, diligence, and analysis" capability extracts, analyzes, and runs multi-step agents across thousands of documents and sources at once. Teams apply it to company and market research, to deal diligence, and to deep analysis. What comes back, in the words of Hebbia's Claude Marketplace listing, is "a clear, sourced answer." Hebbia is a financial services AI platform whose analysis is powered by Claude.